Two developers on a help desk product disagree in code review. Both label the support tickets that they send to Claude in bulk, but one wrote the label's key in snake case and the other in camel case with a capital `ID`. The reviewer wonders which one is broken. Neither is. When creating a batch of message requests with the Message Batches API in the Claude API PHP SDK, the request's identifier key can be written as `customID` or as `custom_id`.

```php
$batch = $client->messages->batches->create(requests: [
    ['customID' => 'req-1', 'params' => [...]],
    ['custom_id' => 'req-2', 'params' => [...]],
]);
```

A third spelling, `customId`, goes out as written and leaves the request with no `custom_id`. On the results side, the property is `customID`, read as `$entry->customID`.